The `/plugin` command in Claude Code appears in three forms in the plugins reference of the claude-automation-recommender skill. The `install` form adds a plugin by name, `list` shows which plugins are installed, and `info` displays the details of one named plugin.

```bash
# Install a plugin
/plugin install <plugin-name>

# List installed plugins
/plugin list

# View plugin details
/plugin info <plugin-name>
```